Marisol builds a note-taking app for iPhone, and a tester asked whether the editor still looks right when the phone is folded shut, propped partway, or spread flat. Her plan was to resize mockups by hand and guess.

The iOS Simulator pane in Claude Code Desktop handles this directly. The pane streams an app running in Apple's simulator next to the conversation with Claude, and it can run an iPhone Duo simulator and fold it into each of three poses: closed, half open, and open. Marisol can watch the real layout change in every pose.

The pane is in public beta on macOS for Pro, Max, Ultra, Team, and Enterprise plans, excluding Enterprise organizations with a HIPAA configuration enabled and anyone using a third-party provider. For the iPhone Duo she also needs Claude Desktop v4.29.0 or later and Xcode 27.1 or later.